# Runbook: A Subagent Seems to Have Stopped Working

Use this when one thread in a Claude Managed Agents multiagent session (beta) has gone quiet. A thread is the isolated event stream in which a single agent runs. Its status changes appear on the session stream, and each status event carries `session_thread_id` and `agent_name`.

**1. Find the latest status event for the thread.** Filter the session stream's events by `session_thread_id`.

**2. Match it against the cases below.**

- **`session.thread_status_running`:** the thread started activity. The session stream gives a condensed view that leaves out some subagent tool calls, so look closer with the Python SDK call `client.beta.sessions.threads.events.list(thread_id, session_id=...)`.
- **`session.thread_status_rescheduled`:** a retryable error occurred and the thread is rescheduling.
- **`session.thread_status_idle`:** continue to step 3.
- **`session.thread_status_terminated`:** the thread has ended. The cause may be an unrecoverable error, but it may also be routine. The thread could have been archived, or it could have been a consultation thread for the advisor (a model that the primary thread consults mid-turn) whose consultation finished.

**3. For an idle thread, read `stop_reason`.** Idle means either that the thread awaits input or that it paused at the session's shared budget, shown as `stop_reason: budget_reached`. The field is shaped like `session.status_idle.stop_reason`.

**4. If the reason is `budget_reached`, check the sibling threads.** A sibling that is still active does not rule out the budget as the cause. Threads pause independently, and a sibling may be finishing its in-flight request. Look also for a thread waiting on `requires_action`, because at the session level that state takes precedence over the cap.